Lesson plans for a full week of chemistry classes ran long, and in early August 2024 an education startup was stitching each plan together from several Claude Sonnet 3.5 calls. The developer wanted more room in a single response.

Since July 15, 2024, Claude Sonnet 3.5 had been able to generate outputs up to 8,192 tokens in length, provided that the request carried a beta header:

```
anthropic-beta: max-tokens-3-5-sonnet-2024-07-15
```

Adding that header to the Claude API requests opened up the longer outputs. The requirement lasted about five weeks. On August 19, 2024, outputs of 8,192 tokens on Claude Sonnet 3.5 came out of beta, and the `max-tokens-3-5-sonnet-2024-07-15` header was no longer required. From that date the startup could drop the header and still get outputs of that length from Claude Sonnet 3.5.